**Timeline: From a Machine Stoppage to the Morning Report in Claude for Manufacturing**

This illustrative sequence places three skills from the Claude for Manufacturing plugin, as described in its claude.com marketplace listing, along the course of a single machine failure.

**Before the failure.** Sensors on the machine are recording, and earlier repairs have left a maintenance history. Part of that history is free text: the close-out notes that technicians wrote when they finished past jobs.

**The machine goes down.** This is the situation that `breakdown-diagnosis` is for. Among its inputs are the sensor window, meaning the readings from the period before the failure, and the asset's maintenance history with those close-out notes. It also reads photos of what the technicians can see.

**Between the stoppage and the next day.** A separate skill, `breakdown-to-next-report`, handles the full chain, which starts when the machine goes down and ends when the diagnosis lands in the next day's production report. It too reads the sensor window and the maintenance history, free-text close-out notes included.

**The following morning.** The morning production report is the output of `daily-production-report`. Its contents include:

- Output against plan, broken out by line, by cell and by product.
- OEE (overall equipment effectiveness), with its availability, performance and quality components shown separately.
- The downtime log, ranked in more than one way, with minutes as one of the measures.

The listing ties `breakdown-diagnosis` to the moment of failure and `daily-production-report` to the morning, while `breakdown-to-next-report` spans the interval from the stoppage to the report.